**The redirect port changes every time someone signs in to our gateway from Claude Code. Can I fix it in place, and use localhost?**

Both are configurable in `inferenceIdpOidc`, the managed setting for company-account sign-in to an LLM gateway (Claude Code v2.1.347 or later). The changing port is the default behavior: Claude Code chooses a free port for each sign-in. To pin it, set `redirectPort`, which takes a number. For the host part of the redirect address, `redirectHost` accepts two string values: `"127.0.0.1"`, used when you leave the field out, and `"localhost"`. Set `"redirectHost": "localhost"` together with your chosen `redirectPort` to get a fixed address.